**Troubleshooting: screenshot and click problems with the computer use tool**

These entries cover screenshots returned to Claude's computer use tool through the Claude API.

*A `tool_result` image fails with a validation error.*
Check whether the image exceeds the model's size limits. With `computer_toolset_20260801` there is no display width or height to declare, and the API performs no downscaling, so it refuses an oversized image. The rule covers zoom images as well as full screenshots. Resize in your own code before returning the result.

*You need a resize formula for a model older than Claude Opus 4.7.*
Those models accept 1,568 pixels on the long edge and approximately 1.15 megapixels overall. In Python:

```python
import math

width, height = 2560, 1440
scale = min(1.0, 1568 / max(width, height), math.sqrt(1_150_000 / (width * height)))
scaled_width = int(width * scale)
scaled_height = int(height * scale)
```

Both dimensions are multiplied by the same factor before the image is sent.

*On a Mac, clicks land at double the expected position.*
Retina displays capture at a device pixel ratio of 2: the screenshot holds two pixels for each logical point along each axis. Claude's coordinates refer to the image, while the click uses logical coordinates. There are two alternative fixes. Downscale the screenshot by 2x before Claude sees it, or divide the returned coordinates by two before clicking.

*The loop performs poorly on a very large display.*
Resolutions beyond 1920x1080 are discouraged for performance reasons. Move to 1024x768 or 1280x720 for ordinary desktop work, or to 1280x800 or 1366x768 for web applications. If the large display has to stay, verify that your coordinate scaling is accurate.